**Q: I run infrastructure, not application code. What does MCP's `x-mcp-header` actually buy my global load balancer?**

It lets the balancer route without parsing the request body. SEP-2243, the Model Context Protocol proposal on Streamable HTTP headers (created 2026-02-04, status Final), describes an `execute_sql` tool that takes a `region` parameter. Without the feature, the load balancer must terminate TLS and parse the entire JSON body to find `"region": "us-west1"` before it can choose between the Oregon and Belgium clusters.

When the server annotates that parameter's schema with `"x-mcp-header": "Region"`, the client detects the annotation and automatically adds `Mcp-Param-Region: us-west1` to the HTTP request, and the balancer routes on that header. SEP-2243 is a historical record, so see the current MCP specification for present requirements.